# Lab exercise: connect three services to Claude on Amazon Bedrock

**Goal.** A shop runs a TypeScript storefront, a C# billing service and a Go worker. Give each one a client for Claude Opus 4.6 on Amazon Bedrock's `bedrock-runtime` endpoint.

**Before you start.** Models numbered 4.6 or lower don't support API version `2026-10-21` on Bedrock, and the latest SDKs send it by default. Install and pin the last major version before it, for example `npm install @anthropic-ai/bedrock-sdk@0`.

**Part 1: TypeScript.**

```typescript
import AnthropicBedrock from "@anthropic-ai/bedrock-sdk";

const client = new AnthropicBedrock({ awsRegion: "us-west-2" });

const message = await client.messages.create({
  model: "global.anthropic.claude-opus-4-6-v1",
  max_tokens: 256,
  messages: [{ role: "user", content: "Hello, world" }]
});
```

This version relies on the default AWS credential providers. To supply keys yourself, add `awsAccessKey` and `awsSecretKey`, plus `awsSessionToken` for temporary credentials.

*Try it:* delete `awsRegion`. The SDK then reads `AWS_REGION` and, failing that, uses `us-east-1`. A region in `~/.aws/config` is not read.

**Part 2: C#.**

```csharp
using Anthropic.Bedrock;
using Anthropic.Models.Messages;

AnthropicBedrockClient client = new(
    await AnthropicBedrockCredentialsHelper.FromEnv()
    ?? throw new InvalidOperationException("AWS credentials not configured.")
);

var response = await client.Messages.Create(new MessageCreateParams
{
    Model = "global.anthropic.claude-opus-4-6-v1",
    MaxTokens = 256,
    Messages = [new() { Role = Role.User, Content = "Hello, world" }],
});
```

**Part 3: Go.** Import `github.com/anthropics/anthropic-sdk-go` and its `bedrock` subpackage, `github.com/anthropics/anthropic-sdk-go/bedrock`. This client uses the default AWS credential provider chain:

```go
client := anthropic.NewClient(
	bedrock.WithLoadDefaultConfig(context.Background()),
)
```

Send the message with `client.Messages.New`, passing a context and an `anthropic.MessageNewParams` value that sets `Model`, `MaxTokens` and `Messages`.

**Check.** All three services pass the same inference profile ID, meaning the `global` prefix, a period and the base model ID.